Claude Fable 5.1 powers a sailing-passage planner that skippers consult across many legs of a voyage. The planner has early legs summarized and sends recent replies back with their reasoning attached. A yacht-charter client now asks for a deployment on Microsoft Foundry hosted on Azure.

The planner depends on compaction and preserved thinking, the Messages API beta (header `compact-2026-09-04`) that lets thinking blocks stay valid in turns kept after an API-written summary. For Claude Fable 5.1, that beta is listed on five platforms: the Claude API, Claude Models on Google Cloud (Google managed), Microsoft Foundry (hosted on Anthropic), Amazon Bedrock and Claude Platform on AWS. Microsoft Foundry (hosted on Azure) is the one that omits it. The developer can propose Anthropic-hosted Foundry, or pick an Azure-listed model: Claude Opus 5.5, Claude Sonnet 5.6, Claude Sonnet 5.5 or Claude Haiku 5.5.